Cross-session message limits in Claude Code cap how many messages one of your sessions can send to your other sessions without input from you. Claude Code 2.1.323 (November 12, 2026) raised two of them. For sessions on the same machine, the number each could send the others without a prompt from you went from about 20 to 100,000. For a session in the Claude Desktop Code tab, the number it could send before waiting for you to type again went from 20 to 100,000.